The redirect parameter `error=access_denied` closes Claude's authorization request with a refusal when people sign up from your connector, a Claude Platform beta service. Your authorization server sends it to the `redirect_uri` from Claude's request, along with the `state` from that request. It applies in two cases. First, the person declines on your permission screen, where they allow or refuse an OAuth client's access to their account with you. Second, your sign-in request to `auth.claude.com` returned `access_denied`, you showed your login page, and the person canceled there.